`/regulatory-legal:cold-start-interview` is the command that invokes the cold-start interview skill of the `regulatory-legal` plugin in anthropics/claude-for-legal. The skill names three occasions for running it: a fresh install, reconfiguring with `--redo`, and re-checking which connectors are actually responding with `--check-integrations`. Its argument hint lists the two flags:

```
argument-hint: "[--redo | --check-integrations]"
```